**Why old delivery results remain after editing a Claude API telemetry destination**

After an organization changes the configuration of a telemetry destination (an OpenTelemetry destination registered with the Claude API), or switches its state, the recorded delivery results are not reset by that change. The independence runs the other way as well: when the API records new delivery results, the destination's `updated_at` value stays as it was. The fields that behave this way are the delivery health fields of `TelemetryDestinationDeliveryHealth` and `TelemetryDestinationSignalDeliveryHealth`.